# The UserPromptSubmit hook in Claude Code

Claude Code hooks are user-defined handlers, such as shell commands, HTTP endpoints or MCP tool calls, that run automatically at set points in a session. The `UserPromptSubmit` event fires when a prompt has been submitted and Claude has not yet processed it. A hook placed there can add context drawn from the prompt or the conversation, validate the prompt, or block certain kinds of prompts.

Typed prompts are only one of the triggers. Claude Code also runs these hooks in the following cases:

- A session-scoped scheduled task fires, and each `/loop` iteration counts.
- A background subagent reports back to the session that launched it.
- Another session sends a message to your main conversation.

Versions before v2.1.328 had one more trigger. When code could run in the background, `command`, `http` and `mcp_tool` hooks also ran on the output of code that Claude ran in a Code Mode session.

The hook runs ahead of every prompt, and model processing waits until it finishes, so a hook that gets stuck stalls the whole session. The default timeout is 30 seconds, and a hook that needs longer can set the `timeout` field in its hook entry.

Some events give a hook no such influence. `InstructionsLoaded`, which fires when a `CLAUDE.md` or `.claude/rules/*.md` file is loaded into context, has no decision control. Its hooks cannot block or alter the load, and Claude Code throws away JSON output fields such as `systemMessage` and `continue`. That event suits audit logging, compliance tracking and observability.